The OpenShell self-hosted sandbox demo in anthropics/claude-quickstarts leaves a Claude Managed Agents session stuck if `on-work.sh`, the host script that starts the session's worker in its sandbox, exits non-zero. The session stays waiting on its tool call. Sending it a new `user.message` event does not help, because the session rejects that event with a 400 error. The remedy has two steps: fix whatever caused the script to fail, then create a new session.